Everything a regional newspaper builds on the Claude API currently lands in one pile: the headline helper, the archive search tool, and every developer's experiments. The editor of digital products wants to split it up but is unsure where to draw the lines.

Workspaces on Claude Platform divide an organization's API usage while billing and administration stay centralized. Three schemes are common:

- **By environment:** development, staging and production each get a workspace.
- **By team or department:** this serves cost allocation and access control.
- **By project or product:** usage and costs are tracked separately for each one.

The choice follows the question being asked. If the paper mainly wants to know what archive search costs compared with the headline helper, a split by product answers it. If the newsroom and the advertising department must each account for their own spending and members, a split by team fits.